On or after January 4, 2027, cloud sessions in Claude Code on the web stop connecting to servers whose only support is DSA or the original Diffie-Hellman. Version 2.1.353 deprecated these connections, and the servers need updating before that date. Separately, a setup script for a cloud environment may need the environment's network secrets, for example to reach a company's own registry. Since that release, the script gets them by putting `with-network-secrets` in front of the command.